**What's new in Claude Code's fullscreen view in 2.1.353, and can I switch any of it off?**

Version 2.1.353 added four visual features to fullscreen, and none of them applies on third-party providers:

- Image thumbnails in the transcript, in the Ghostty and kitty terminals. Click one to enlarge it.
- Tooltips that show a link's address when you hover over it.
- A hand pointer over buttons and links, in Ghostty, kitty and foot.
- A dimmed transcript behind dialogs such as `/model`.

The thumbnails and the dimming each have a variable that turns them off:

```bash
CLAUDE_CODE_IMAGE_THUMBNAILS=0
CLAUDE_CODE_DIM_BEHIND_DIALOGS=0
```

The first variable removes the image thumbnails, and the second stops dialogs from dimming the transcript.